Among the tools in the Promptless plugin for Claude, six have names that refer to tasks. They are `submit_documentation_task`, `get_task_status`, `list_recent_tasks`, `wait_for_task_update`, `send_task_message` and `answer_task_question`. Their names point to submitting a documentation task, getting its status, listing recent tasks, waiting for an update, sending a message and answering a question. The Claude marketplace listing for Promptless shows all six.